To point a Claude Managed Agents (beta) agent's web searches at particular sites under `limited` networking, a developer names them in two places. The first is the cloud environment's `allowed_hosts`, which covers the sandbox and the web tools alike. The second is on the `web_search` tool itself, and it is what makes the tool search those sites: the `allowed_domains` list.